# Design note: where data goes in the Claude Desktop 3P built-in browser

The built-in browser of Claude Desktop on third-party (3P) is a **Browser** pane in tasks and Code sessions. Four boundaries describe how it handles traffic and data.

**Network.** The user's device loads the pages directly. Whatever proxy, firewall, and DNS filtering the organization's network uses therefore covers them.

**Storage.** The pane has browser storage of its own on the device, apart from the user's other browsers, and its sign-ins and cookies stay there. Tasks hold on to them until the user clicks **Clear browsing data** in the pane's menu.

**What Claude sees.** The app keeps password, one-time code, card, and Social Security number fields out of Claude's screenshots and page reads, provided that it recognizes them. Tasks have this protection from Claude Desktop 6.28899.2, and Code sessions from 18.35363.0. Two gaps remain. A script that Claude runs on a page can still read such a field, and a Code session still shows Claude these fields on a `localhost` page and in a local file.

**Automatic deletion.** Version 20.3155.0 or later saves a Code session's open tabs and visited addresses in encrypted form, except in a HIPAA-ready organization on the Enterprise Admin Console. The app deletes both after an administrator turns off the built-in browser. It goes further at sign-out if the sign-in doesn't tell it who the user is, for example with AWS SSO or an API key: the tabs, the addresses, and the pane's sign-ins and cookies are all deleted.